**Fixing a failing test: one tool for commands, one for files**

To repair a bug through the Claude API, Claude might issue several shell commands that build on one another, then open a source file and change it. The commands call for a persistent session that keeps its state, which the bash tool provides. Viewing and modifying the file to debug, fix, or improve code is the text editor tool's role. Your application runs both, since each is an Anthropic-schema client tool: a published schema that Claude is trained on, with execution on your side.